**How can I see what tools my MCP server gives Claude Code?**

*New to this. I hooked up a Model Context Protocol (MCP) server over SSE and want to look at its tools. Also, what happens if the connection drops?*

Open the `/mcp` view in Claude Code. Version 1.0.18 (June 9, 2025) added a detailed display of MCP server tools there, and version 1.0.44 (July 7, 2025) extended the view to show tool annotations and tool titles.

```
/mcp
```

On dropped connections, 1.0.18 also introduced auto-reconnection for MCP SSE connections when they disconnect. One more 1.0.44 change matters if your server's tools return links to resources: that release added support for tool results of type `resource_link`.